# Code review: calling an uploaded custom skill from the Python SDK

The draft below uploads a custom Claude skill and asks it for a discounted cash flow (DCF) workbook. It is reviewed against the Claude Cookbook notebook "Building custom Skills for Claude" (October 15, 2025). `create_skill` is that notebook's helper, and the file functions come from its `file_utils` module.

```python
result = create_skill(client, str(skill_path), "Financial Modeling Suite")
skill_id = result["skill_id"]

response = client.beta.messages.create(
    model=MODEL,
    max_tokens=4096,
    container={"skills": [
        {"type": "custom", "skill_id": skill_id, "version": "latest"},
        {"type": "anthropic", "skill_id": "xlsx", "version": "latest"},
    ]},
    messages=[{"role": "user", "content": "Value TechCorp."}],
)
download_all_files(client, response, output_dir=str(OUTPUT_DIR), prefix="dcf_model_")
```

**The upload is unchecked.** Test `result["success"]` first. Success brings `skill_id` (the value that message requests reference) and `latest_version_id`, and failure brings `error`.

**Two arguments are absent.** The method and `max_tokens=4096` match the notebook's DCF call, but that call also passes these:

```python
tools=[{"type": "code_execution_20250825", "name": "code_execution"}],
betas=["code-execution-2025-08-25", "files-api-2025-04-14", "skills-2025-10-02"],
```

**The prompt is thin.** The notebook's version supplies historical financials, projections, and market assumptions: WACC (weighted average cost of capital), tax rate, net debt and shares outstanding. It then names five parts of the Excel model: revenue projections, free cash flow calculations, terminal value, the enterprise value to equity value bridge, and a sensitivity table covering WACC and terminal growth.

**The download is unconditional.** Look for file IDs before fetching anything, then print the summary:

```python
file_ids = extract_file_ids(response)
if file_ids:
    results = download_all_files(
        client, response, output_dir=str(OUTPUT_DIR), prefix="dcf_model_"
    )
    print_download_summary(results)
```